**Q: Order of operations when iterating a Claude app against an eval? I keep editing first and looking at failures afterward.**

Reverse that. Each hill-climbing round, meaning one attempt to improve the Claude-powered app against a fixed eval, goes through four stages in this order: analyze, apply, run, record. Analysis comes first: a change is proposed from the previous round's train-split evidence, and its rationale goes into `vN/change.md`, where `vN` is that round's directory. Then the change is applied, the eval is run, and the outcome is recorded before the next round begins. Analysis can be short. If the user named a fix or the last result points straight at one, write `vN/change.md` directly without spawning an analyzer subagent.